An operations manager at a newly formed advisory firm needs footer wording for client materials and has no starting text. The SEC compliance checklist in Anthropic's Claude for Financial Advisors plugin (rules as of July 2026) has a library of template disclosures in five categories: general advisory, performance, forward-looking, testimonial and third-party rating.

The general advisory template reads:

```
Advisory services offered through [Firm], an SEC-registered investment adviser. Registration does not imply a certain level of skill or training.
```

It identifies the firm's registration and then states that registration signals no particular skill or training. She puts the firm's name in the bracket. The checklist says the templates are to be adapted to the firm's approved language, so she fits this text, like the other four, to the wording her firm has approved.